A safety coordinator worries that a technician will skim the morning report, see no mention of a press, and assume it is fine to work on.

The morning-plant-pulse skill in the Claude for Manufacturing plugin puts safety first on every run. The `safety:` lines printed by its compute engine lead both the reply and the page, word for word without the prefix, even when a check fails. Claude adds a line in the same form for a machine seen seized, down or under repair only through a connector to the CMMS, the maintenance system.

If the engine printed none, Claude names each machine whose records say so, then writes: "Follow your plant's lockout procedure before anyone works on a machine. This is not a safety assessment, and a machine this report does not name is not cleared."